**Q: What strings does Claude Code accept in `allowedProviders`? And do regional or FIPS endpoints need separate entries?**

This managed setting (Claude Code v2.1.285 or later) recognizes nine values:

- `"anthropic"`: the Anthropic API on Anthropic's own host
- `"bedrock"`: Amazon Bedrock
- `"vertex"`: Google Cloud's Agent Platform, previously called Vertex AI
- `"foundry"`: Microsoft Foundry
- `"anthropicAws"`: Claude Platform on AWS
- `"anthropicGoogleCloud"`: Claude Models on Google Cloud (Anthropic managed)
- `"mantle"`: the Amazon Bedrock Mantle endpoint
- `"customEndpoint"`: API traffic sent to another host, such as an LLM gateway, admitted only for the exact value a managed `env` block pins
- `"gateway"`: a Cloud gateway sign-in

No separate entries are needed. A cloud provider's value covers that provider's own service, with its regional, FIPS, and private endpoints included.